**If Anthropic runs the tool for me, like searching the web or executing code, is there one flat server tool rate?**

No single rate covers them. Server tools on the Claude API run on Anthropic's infrastructure, and some of them add usage-based charges on top of token costs. The web search tool and the code execution tool each have their own rates. Web search charges per search performed, so this Python request is billed for its tokens and for the searches that are run:

```python
client = anthropic.Anthropic()
response = client.messages.create(
    model="claude-opus-5-6",
    max_tokens=4096,
    tools=[{"type": "web_search_20260209", "name": "web_search"}],
    messages=[{"role": "user", "content": "What is the latest on the Mars rover?"}],
)
```

Check the usage and pricing of each server tool that you enable.